Getting an iOS app to join and start Zoom meetings comes before any interface customization: the default UI of the Zoom Meeting SDK stays in place until that basic join/start behavior works. Alongside this, the permission flows for camera and mic should be confirmed. Both recommendations appear in the practical guidance of `references/ios.md`, the iOS pointers page in the meeting-sdk skill of the partner-built Zoom plugin in anthropics/knowledge-work-plugins.